SDK packages for Claude Platform on AWS have different names from their Amazon Bedrock counterparts in these five languages:

| Language | Amazon Bedrock | Claude Platform on AWS |
| --- | --- | --- |
| Python | `anthropic[bedrock]` | `anthropic[aws]` |
| TypeScript | `@anthropic-ai/bedrock-sdk` | `@anthropic-ai/aws-sdk` |
| C# | `Anthropic.Bedrock` | `Anthropic.Aws` |
| Java | `com.anthropic:anthropic-java-bedrock` | `com.anthropic:anthropic-java-aws` |
| Rust | `anthropic --features bedrock` | `anthropic --features aws` |

PHP uses `anthropic-ai/sdk` on both platforms, and Ruby uses `anthropic` on both. The platform-specific client for Claude Platform on AWS is in beta.